**Are "adaptive thinking" and "extended thinking" two names for the same Claude feature? I see both terms and can't tell.**

They are different modes, and the difference is who decides the amount of thinking. Under adaptive thinking, the Claude model chooses how much to think, and you steer it through the effort parameter. Under extended thinking, you set the amount by hand with `budget_tokens`; this is the manual mode found on earlier Claude models.

Claude Opus 4.8 and Claude Haiku 5.5 use adaptive thinking. Claude Fable 5.2, Claude Opus 5.6 and Claude Sonnet 5.6 use it as well, and on those three it is always on. When an example sets `budget_tokens`, you are looking at extended thinking.